After changing the address, key and model name, a developer expected her genealogy app's family-story writer to run on Claude. It doesn't, and the request log shows the calls going to `POST /v1/responses`.

That path is OpenAI's Responses API, and the Claude API's OpenAI SDK compatibility layer does not support it. The layer, which lets an official OpenAI SDK test Claude models, requires Chat Completions at `POST /v1/chat/completions`. In Python, the call becomes:

```python
import os

from openai import OpenAI

client = OpenAI(
    api_key=os.environ.get("ANTHROPIC_API_KEY"),
    base_url="https://api.anthropic.com/v1/",
)

response = client.chat.completions.create(
    model="claude-opus-5-6",
    messages=[{"role": "user", "content": "Write a short story about a 1920s ship crossing."}],
)

print(response.choices[0].message.content)
```

Each place in the app that uses the Responses API needs the same move to Chat Completions before it can reach `claude-opus-5-6` or another Claude model through this layer.